**A different backup plan on turn 12 than on turn 1**

Partway through a long agent loop, you might want a different fallback setting from the one you started with. A Claude API message thread (beta, a conversation that the server keeps so you send only new messages) allows that change in value between requests. It doesn't allow switching the feature on or off midway: a thread created with the parameter needs it on all requests, and one created without it must never receive it. The parameter in question is `fallbacks`, which controls server-side fallback.